An infrastructure lead at a game studio runs everything on Google Cloud. The only sample request he has found for registering an encryption key with Anthropic uses an AWS ARN, and he doesn't know what to send in its place.

The Claude API's beta Create External Key endpoint has a Google Cloud form of `provider_config`, named `BetaGCPExternalKeyConfig`. It has two fields: `type`, set to `"gcp"`, and `key_name`, set to the full resource name of the Cloud KMS key.

```bash
curl https://api.anthropic.com/v1/organizations/external_keys \
    -H 'Content-Type: application/json' \
    -H 'anthropic-version: 2026-10-21' \
    -H "Authorization: Bearer $ANTHROPIC_API_KEY" \
    -d '{
          "provider_config": {
            "type": "gcp",
            "key_name": "FULL_RESOURCE_NAME_OF_THE_CLOUD_KMS_KEY"
          }
        }'
```

He replaces the placeholder with his key's full resource name. The request omits `user_profile_id` because this is the studio's own key; a customer's key must be bound to that customer's user profile at creation.